**What happens when Claude goes over the web search `max_uses` limit?**

*I set `max_uses` on the web search tool in the Messages API. What failure should my code expect once the cap is exceeded?*

That depends on how the search was called. For a direct call beyond the allowed number, the `web_search_tool_result` block is an error carrying the code `max_uses_exceeded`. For a call made from code execution, the code execution run itself ends with an error. Code execution calls are how dynamic filtering works: Claude runs code that filters search results before they reach the context window. On `web_search_20260209` and later, `allowed_callers` defaults to `["code_execution_20260120"]`, so a handler that only checks for `max_uses_exceeded` would miss the code execution case on those versions.